**Q: Checking my understanding before a deployment meeting: in Tines 3B, a proposed change stays out of production until it's approved. Correct?**

Correct. Tines 3B keeps proposed changes separate from production until they have been reviewed and approved, so both steps come before a change reaches production. The product's Claude Marketplace listing names two further deployment safeguards: software runs with isolated execution, and credentials get secure handling. All three appear under the heading "Deploy with confidence." Tines 3B's Autofix and Autotune features follow the same review pattern, since they propose repairs and improvements for review.